Lawstronaut, a plugin in the Claude marketplace that connects Claude to a legal-data server over the Model Context Protocol, states the size of its collection at the top of its listing. The listing reads: "52+ million verified legal records, sourced directly from official authorities." Both the count and the description of the records as verified are Lawstronaut's own claims, as published on its marketplace page.